**So I was skimming FactSet AI-Ready Data for Claude and mostly noticed the prices and fundamentals stuff. What else is in there, say for people, events or supply chains?**

The tool list has names for each of those. FactSet AI-Ready Data, the Claude marketplace listing that connects FactSet's financial data and analytics to Claude, includes FactSet_People, FactSet_CalendarEvents and FactSet_SupplyChain. It also names FactSet_EntityReference, FactSet_GeoRev, FactSet_RBICS, FactSet_QFL, FactSet_TermsConditions and FactSet_UnstructuredContent. That makes nine of the 24 tools on the listing. They appear in the same list as FactSet_GlobalPrices and FactSet_Fundamentals, and like those two, each carries the "FactSet_" prefix.